**Q: I set a minimum quality score for our Claude cost-cutting project, but I can't tell how far above it a cheaper setup must land before I trust it. Where does that number come from?**

It comes from the noise bar, meaning how much your eval score moves when nothing changes. Measure it before you begin walking through model × effort cells (the combinations of Claude model and effort level you're testing). There are two ways to get it: rerun the incumbent configuration, the one you're trying to beat, several times, or compute pass@k over results files you already have.

With that figure in hand, the margin over your quality floor and the rule for promoting a cell to incumbent both rest on a concrete number. A cell that passes by less than the noise bar gets a second run before promotion.